# Timeline: the limits a Zoom Cobrowse SDK session meets from start to end

A Zoom Cobrowse SDK session links a customer, whose page is shared, with agents, who view it after entering a PIN. The limits below are those given by the `zoom-cobrowse-sdk` skill in the partner-built Zoom plugin (anthropics/knowledge-work-plugins), arranged in the order a session can run into them.

**Starting.** Each browser may hold 1 active session. Going past that produces error 1004, `SESSION_COUNT_LIMIT`.

**Using the PIN.** PIN codes are capped at 10 characters, and breaking the cap brings error 1008, `SESSION_PIN_INVALID_FORMAT`.

**Joining.** There is room for 1 customer and 5 agents. A second customer triggers error 1012, `SESSION_CUSTOMER_COUNT_LIMIT`, and a sixth agent triggers error 1013, `SESSION_AGENT_COUNT_LIMIT`.

**Waiting.** Once an agent has waited 3 minutes for the customer, the session ends automatically.

**Refreshing the page.** A refresh opens a 2-minute window, and the session ends if it is not reconnected in that time. At most 2 reconnection attempts are made, and after 2 failures the session ends. The skill's recovery pattern checks the status at initialization:

```javascript
ZoomCobrowseSDK.init(settings, function({ success, session, error }) {
  if (success) {
    const sessionInfo = session.getSessionInfo();
    if (sessionInfo.sessionStatus === 'session_recoverable') {
      session.join();  // Auto-rejoin previous session
    } else {
      session.start({ sdkToken });
    }
  }
});
```

Reconnecting after a refresh also depends on third-party cookies. It is affected in browser privacy mode, in Safari when "Prevent cross-site tracking" is on, and in Chrome when "Block third-party cookies" is on. Enabling third-party cookies in the browser's settings is the fix.